**Auditing service account memberships of an archived workspace**

To audit which service accounts hold memberships in a workspace that has been archived, use `GET /service_accounts/{id}/workspaces` in the Claude API. The workspace-based listing does not serve this purpose. Sending an archived workspace's ID to `GET /v1/organizations/workspaces/{workspace_id}/service_accounts` produces a 400 response, since List Service Account Workspace Members does not list members for archived workspaces.